Badges on a print-on-demand shop's security overview should say what kind of sign-off each control has, but the `attestation` object has no field for that value. The overview uses the Security posture results of Claude Platform's Compliance API, and the kind of control supplies the answer. Every attestation shown on an automatic control is an accepted risk, so the badge there can always read "Accepted risk"; while it is in effect on a failing check, `status` is `failed_check_accepted_risk`. On manual controls both Completed and Accepted risk attestations are shown, and while they are in effect `status` separates them as `attested_completed` or `attested_accepted_risk`.

One more rule governs the automatic badge. An attestation on an automatic control is not in effect while the value that the check reads differs from the value it was saved on, so the overview should check `state` before presenting the badge as active.